Context editing affects prompt caching differently under each of its two strategies. With tool result clearing (`clear_tool_uses_20250919`), cached prompt prefixes are invalidated when content is cleared. With thinking block clearing (`clear_thinking_20251015`), the outcome depends on what happens to the blocks: kept blocks leave the prompt cache preserved, and cleared blocks invalidate it at the point where the clearing occurs. Both strategies belong to the Claude API's context editing beta and need the `context-management-2025-06-27` header.